A university's software team is building a report that separates official Claude plugins from those staff made for themselves. The report also shows the rollout setting of each official one. The script crashes on empty values for about half the rows.

In the Plugins API (Claude Enterprise organizations only), check `owner` first. It takes one of two shapes:

```json
{"type": "organization"}
```

```json
{"type": "user", "user_id": "user_..."}
```

The second shape marks a plugin in a member's personal marketplace. For an organization-owned plugin, `organization_installation_preference` holds the organization-wide installation value, such as `not_available` or `required`. `organization_installation_preference_inherited` says whether that value comes from the marketplace's default. For a member-owned plugin both fields are `null`, which explains the crash. The script should read those two fields only when `owner.type` is `organization`.